**Dropped the effort setting, answers still long**

*Chat widget on Claude Opus 5. Small window, big replies. Turned effort down, length hardly changed. What now?*

Ask for brevity in the prompt. Claude Opus 5 is an exception to the more concise style of Claude's latest models: its default user-facing responses can run long, and lowering the effort setting doesn't reliably shorten them. The recommended fix is an explicit instruction to be concise. For a chat widget, you might write something like:

```text
Keep your replies concise. They appear in a small chat window.
```

The Claude Opus 5 prompting guide has a sample instruction under "Response length and verbosity".